# Worked example: checking an MCP skill's limits before any download

Under SEP-2640, the MCP Skills Extension proposal (created 2026-04-23, Final; later protocol changes appear in the current MCP specification), a skill entry's `resources` array lists every file of the skill. One item looks like this:

```json
{
  "uri": "skill://pdf-processing/SKILL.md",
  "digest": "sha256:d5e6f7a8...",
  "size": 5120
}
```

The digest is shortened here. A real value is `sha256:` followed by 64 lowercase hexadecimal characters, the SHA-256 hash of the raw bytes of the file at `uri`.

Two limits apply to each skill: 512 `resources` entries, counting `SKILL.md`, and 16 MiB (16,777,216 bytes) summed over `size`. Since the array is complete, a host can test both without retrieving a single file. This plain Python function takes an entry whose `resources` is an array:

```python
def within_limits(entry):
    files = entry["resources"]
    total = sum(f["size"] for f in files)
    return len(files) <= 512 and total <= 16_777_216
```

Suppose `pdf-processing` has six files of 5120, 18433, 4096, 1210, 1388 and 1472 bytes. The count is 6 and the total is 31,719 bytes, so the function returns `True`. The comparisons use `<=` because hosts MUST support skills up to and including both limits.

A `False` result leaves the host with a choice, because hosts MAY support larger skills. Servers SHOULD NOT publish such a skill in the first place, as no conforming host is guaranteed to load it. A host that declines on these grounds SHOULD tell the user the reason, for example that the skill lists 600 files against a limit of 512, instead of failing silently on a later read.